# Claude Code 2.1.359 by operating system

Several additions in Claude Code 2.1.359 (January 5, 2027) matter on one operating system in particular. This reference sorts them by platform.

## Linux

The sandbox restricts what commands run by Claude Code can do. On Linux, the transcript view gained the list of requests that the sandbox blocked, which shows what was refused. The release also added a warning for when sandboxed commands can't write to a folder you allowed because the folder is reached through a symlink; that warning was not listed as specific to Linux.

## macOS

In the VS Code extension, Ctrl+Esc was added to focus Claude, since recent macOS versions take Cmd+Esc for Game Overlay. If Cmd+Esc no longer reaches Claude, use Ctrl+Esc.

A locked macOS keychain can stop `claude mcp remove` from deleting an MCP server's saved sign-in. The release added a warning for when the command can't delete the sign-in, and the locked keychain is one example of a cause.

## Windows

`claude doctor` gained a warning that explains a stray file named `nul`. A hook or a status line is what leaves that file behind.

Mod authors gained Windows support for `$.audio.speak`. In a separate change for mods that named no platform, a mod became able to call `on()` from any hook, which lets it add a hook only at the point when that hook is needed.